**Worked Example: Checking an SSO Connection from Claude with the WorkOS Connector**

Suppose a WorkOS user has added the WorkOS connector from the Claude marketplace and wants to check on an organization's SSO (single sign-on) connection.

**Step 1: State the request.** The user writes in everyday wording, for example: "Look up this organization and check its SSO connection." Both tasks, looking up an organization and checking an SSO connection, are among the things the connector is built to handle.

**Step 2: Let Claude find the operation.** The connector spans 300+ operations across the WorkOS platform. The user does not have to name one, because Claude can list the supported operations together with their inputs and then pick the one that fits the request.

**Step 3: Follow up.** From there the user might ask Claude to audit a particular user's memberships, inspect the Directory Sync (SCIM) setup, or review roles and permissions. Asking for a change is also possible.

**The tools involved.** Although the operation count runs into the hundreds, the connector provides Claude with just four tools:

```
list_operations
mutate
query
whoami
```

Keep the two numbers apart when describing the connector. The figure 300+ counts WorkOS operations that a request can reach, while four is the number of tools the connector exposes: `list_operations`, `mutate`, `query` and `whoami`.